**Preparing `cma-values.yaml` for a reinstall**

`cma-values.yaml`, the sandbox values file of a self-hosted Claude Managed Agents environment, gets one edit and one check before the sandbox chart is reinstalled on a GKE cluster that dropped the Agent Sandbox `v1alpha1` API. The edit is deleting `gke.sandboxAPIVersion`, if you had set it. The check is that `image.tag` or `image.references`, where present, agrees with the release that the server runs. Every other `egress` and `gke` value stays as it is, since a reinstall leaves old policies in place.